**L'Oréal's Claude analytics system pulls from the company's own data platform and handles who can access what, correct?**

Correct on both points. L'Oréal's conversational analytics system, in which Claude orchestrates multiple specialized agents to answer employees' data questions, queries L'Oréal's Beauty Tech Data Platform in natural language. While doing so, the system manages user identity and access controls. The Claude Platform case study on L'Oréal states this without detailing the mechanism. It does note that L'Oréal needed to maintain security and governance as it spread AI capabilities across its global workforce.